**I thought the Redocly plugin for Claude was just a connector to redocly.com. Is that all it contains?**

No, the connector is only one part of it. The Redocly plugin in the Claude marketplace does include a Redocly connector that connects to redocly.com, but it also ships seven skills, each aimed at a particular kind of Redocly job:

- `recheck-config`
- `recheck-lint`
- `redocly`
- `redocly-api-docs`
- `redocly-authoring`
- `redocly-cli`
- `redocly-lint-rules`

Two of them concern recheck settings and checks, three concern setting up and writing documentation projects, one covers Redocly CLI, and one implements lint rules.